Farah runs IT for a logistics firm that deploys Claude Desktop on third-party (3P) and has already disabled the telemetry that goes to Anthropic. Her manager now asks how the team can look back at how the app was used last month, and she has nothing to show.

The feature that fits is the telemetry export. Claude Desktop on 3P can send session activity to an OpenTelemetry collector that the organization runs itself, and this works independently of whatever is or isn't sent to Anthropic. It is the recommended way to retain an audit trail where Anthropic-bound telemetry is disabled. Farah turns it on by preparing a collector and setting `otlpEndpoint` to its address in the configuration that her devices receive.

She should tell her manager about one limit: the export isn't a complete record of a session. It also includes each user's identity, which she should know before starting.